**The `adaptive` thinking type**

`adaptive` is the value to give `thinking.type` in a Claude Messages API request when the model is Claude 4.6 or later and has thinking off by default. Sending it lets the request use thinking on such a model. Defaults differ between models: `claude-opus-5-6` has thinking on by default, so it can think with no `thinking` setting in the request. The field is added to the request like this:

```json
{"thinking": {"type": "adaptive"}}
```